January 2026 is how far the training data reaches for two Opus versions, Claude Opus 4.7 and Claude Opus 4.8. Moving from 4.7 to 4.8 does not bring a later knowledge cutoff. Claude Opus 4.6 has an earlier one, August 2025, and Claude Opus 5 has a later one, May 2026. For anything after January 2026, replies from Claude Opus 4.7 or Claude Opus 4.8 may be inaccurate.